Each message typed into a fitness-coaching chat shows up twice, and occasionally the Stop button spins forever. Both bugs come from how the Claude Managed Agents stream treats events that the client sent.

The stream echoes them back: `user.message`, `user.interrupt`, `user.tool_confirmation`, `user.tool_result`, `user.custom_tool_result` and `user.define_outcome`. An app that draws a message on send and again on echo doubles it, so the echo should update the existing bubble or be the only thing drawn.

The endless spinner comes from an exception. A `user.interrupt` sent while the session is paused at its budget is accepted and ignored, and it never appears on the stream. A second exception affects Approve and Deny buttons: a `user.tool_confirmation` for a call that closed first is not echoed either. Neither control should wait indefinitely for its echo before it resets.